For an AI/ML pipeline to work on a Zoom meeting, something has to sit between the two and deliver the meeting's audio, video and transcript. That middle position is filled by RTMS (real-time media access) or by a bot SDK, so data moves from meeting to RTMS or bot SDK to pipeline. This three-step flow is the architecture laid out in the AI Integration guide of the Zoom plugin for Claude, found in anthropics/knowledge-work-plugins.